# Troubleshooting: after an Outcomes loop ends in Claude Managed Agents

These entries cover the Claude Managed Agents beta with the Anthropic Python SDK. An outcome is a grade-and-revise loop, started by a `user.define_outcome` event, in which a grader checks a writer agent's artifact against your rubric.

**I need to look back at what happened in the session.**
Iterate over the session's event log. Here `client` is `anthropic.Anthropic()` and `session` is the session that ran the outcome. The beta identifier is the one the Claude Cookbook Outcomes guide used when it was published on May 3, 2026.

```python
BETAS = ["managed-agents-2026-04-01"]

for ev in client.beta.sessions.events.list(session.id, limit=1000, betas=BETAS):
    print(ev.type)
```

**Some tool events for my file don't contain the whole text.**
Check `ev.name` on the `agent.tool_use` event. The complete file is in `ev.input["content"]` for a `write` call. An `edit` call carries a pair of strings, `ev.input["old_string"]` and `ev.input["new_string"]`. To arrive at the file as the agent left it, start from the `write` content and apply every later `edit` in sequence.

**I want the same session to meet a second rubric.**
Outcomes run one at a time per session, so let the current loop terminate first. Its result arrives as `ev.result` on a `span.outcome_evaluation_end` event, and the guide's code stops listening on `satisfied`, `max_iterations_reached`, `failed` or `interrupted`. Once the loop has terminated, the session is conversational again. The next `user.define_outcome` event begins a new outcome, which is how outcomes are chained.